**When are new pods blocked during a Helm MCP tunnel correction?**

New pods are unable to start for one stretch of a domain or ID correction on a Claude Enterprise MCP tunnel that uses Helm and a setup-issued server certificate. The stretch ends when setup passes. So the order is fixed: without Argo CD, draft `helm upgrade` first and hold it, then run it with no delay once the domain is cleared. With Argo CD, begin the sync at that same point. The command that opens the stretch is this one:

```bash
kubectl -n mcp-tunnel patch secret mcp-tunnel -p '{"data":{"tunnel-domain":null}}'
```